**Review comments aimed at bugs in running code**

Errors that a compiler or a type checker would catch are one kind of problem, and bugs that appear only once the code is running are another. On December 18, 2026, Claude Code 2.1.353 dropped the search for the first kind so that comments would concentrate on the second. The feature that changed was Code Review.